**Why the SDK call goes inside your own span in Ruby**

For a Claude API span to join a trace that a Ruby application already records with OpenTelemetry, it needs a chain of containment leading back to the application. From the inside out, the API span sits in the SDK span created for the Anthropic Ruby SDK call, and the SDK span sits in a span that the application opened. The chain forms when the SDK is called from inside the application's span, for instance in the block given to `tracer.in_span`, where `tracer` is the application's tracer.

```ruby
tracer.in_span("summarize_issues") do
  # call the Anthropic Ruby SDK here
end
```